Getting a `file_id` for a local document in Python takes one call. Open the file with `"rb"` for a binary handle, put the filename before it and the MIME type after it in a tuple, and read `id` from the result. The Python SDK method that does this for the Claude Files API is `client.files.upload`:

```python
uploaded = client.files.upload(
    file=("report.pdf", open("/path/to/report.pdf", "rb"), "application/pdf"),
)
print(uploaded.id)
```